**Q: I'm new to the Claude API and poking around the beta sessions API. I found my session and one of its threads, but now I'd like a list of the events on that thread. Where do I send the request?**

Use List Session Thread Events. Take the path of the thread, add `/events` to the end, and send a GET request:

```
GET /v1/sessions/{session_id}/threads/{thread_id}/events
```

Both placeholders need real values: `{session_id}` identifies the session and `{thread_id}` identifies the thread within it. A neighbouring endpoint has a similar name, Stream Session Thread Events, but its path ends in `/stream` instead. For listing a thread's events, the suffix you want is `/events`.